A renter arrives at a Fresno housing clinic holding eviction papers served a few days earlier. The student doing intake needs a sense of how little time there is, both now and if judgment later goes against the client.

Anthropic's legal-clinic plugin (Claude for Law School Clinics) keeps rough sanity-check ranges, called plausibility bands, for California unlawful detainer (UD) cases. A UD response, post-AB 2347, is put at about 10-14 calendar days after service. The actual date is computed in court days per CCP § 1167 and § 12a, and must be confirmed against the current rule.

After judgment, a motion to stay is put at about 5 calendar days, with CCP § 918 and local rules cited and a note of emergency timelines. The plugin does not compute either date, and its citations are marked `[model knowledge — verify]` unless the supervisor has replaced them.